Protocol translation in the Claude SDKs' platform clients means moving parts of a request to where a platform takes them: `model` goes into the URL, while `anthropic_version` and `anthropic_beta` go into the body. The CLAUDE.md file of anthropics/anthropic-sdk-typescript classifies this as mapping, not as rewriting the request. In that repository the platform clients live in `packages/{aws,bedrock,foundry,google-cloud,vertex}-sdk` and are released as separate packages.